**What the May 2024 Consumer Terms of Service update clarified**

Anthropic's Consumer Terms of Service update, effective May 1, 2024, dealt with subscriptions purchased via an app. It clarified two things for those buyers: how they could pay for a subscription to Anthropic's consumer services, and how they could manage it. Claude Pro was given as an example of such a service. This was Anthropic's high-level summary of the update, and the company encouraged users to read the full terms.